Playbook positions, review framework, house style and supervision model are examples of setup questions that each plugin in Anthropic's claude-for-legal repository keeps for itself. Other details are common to all of them: the practice setting, the company's name, industry, what it sells, its size, jurisdictions, regulators, risk appetite and escalation names. The corporate-legal plugin's cold-start-interview skill assigns that second group to the shared company profile, `company-profile.md`, and says not to re-ask them once that file exists.